**Why is `default_installation_preference` null on some marketplaces and `not_available` on others?**

The difference is ownership. In the Claude Enterprise Plugins API, a member's personal marketplace always reports `null` for this field. An organization marketplace reports the organization-wide value that applies to every plugin in it without a setting of its own, and that value is `not_available` if nobody has ever set a default.

So `null` doesn't mean an admin forgot to choose; it marks a personal marketplace. On an organization marketplace, `not_available` can be the never-set state. A plugin that holds its own organization-wide installation setting uses that setting rather than the marketplace default.